**Beyond status, thread and budget events, what else can a Claude Managed Agents session notify me about? Python handler, if that matters.**

Three more types exist. `session.outcome_evaluation_ended` reports that the outcome grader finished one iteration, not necessarily all grading. `session.updated` reports a change to session properties such as the name or configuration. `session.deleted` reports permanent deletion, and since no session object remains, you skip the fetch and treat the event as final.

```python
data = event.data  # event from client.beta.webhooks.unwrap()
match data.type:
    case "session.updated" | "session.outcome_evaluation_ended":
        session = client.beta.sessions.retrieve(data.session_id)
        save(session)
    case "session.deleted":
        mark_deleted(data.session_id)
```

Here `save` and `mark_deleted` stand for your own functions.